**Inspecting one work item from the shell**

To see the details of one unit of work in a self-hosted environment from a terminal, put the environment ID and the work item ID in the URL, add the version and beta headers, and pass the Claude API key in the `Authorization` header:

```bash
curl https://api.anthropic.com/v1/environments/$ENVIRONMENT_ID/work/$WORK_ID \
    -H 'anthropic-version: 2026-10-21' \
    -H 'anthropic-beta: managed-agents-2026-04-01' \
    -H "Authorization: Bearer $ANTHROPIC_API_KEY"
```

This command is a request to the Claude API's beta Get Work Item endpoint, which does not accept the environment key or the item's `secret` in place of the API key.